Regional endpoints are the endpoint type that Claude in Amazon Bedrock (`bedrock-mantle`) offers for data-residency requirements. Each one resolves to the single AWS region that you specify, and it carries a 10 percent pricing premium over a global endpoint. An inference profile is the option for routing across multiple regions within one geography. The geographies available for inference profiles are US, EU, JP, and AU.